A solo founder maintains a small helper agent whose whole job is a short checklist over a few API calls, and he suspects it does not deserve to be separate. In anthropics/single-agent-loop-kit, the support-desk example's audit of 2026-10-08 gave two such subagents the verdict "fold", meaning they go into the main agent. Confidence was high for both.

Returns is a fixed procedure and a policy over three API calls. It reads about 2.7k tokens per call (a trace median of 2,674 input tokens), and nothing in it needs its own context. Account is smaller still: two lines of prompt over three API calls, at about 1k tokens per call (median 1,056). The cited prompt lines are `returns.md:4-19` and `account.md:3-4`.